**Checklist: before putting a number on a Claude cost lever**

A cost lever is one change that could lower spend, such as prompt caching, batch processing or lower effort. Its ceiling is the most it could save. Ceilings are worked out before any code is edited so that the shortlist has an order.

1. **Name the platform the workload runs on.** First-party Claude API availability is no evidence of availability on Bedrock, Vertex, Foundry, Claude Platform on AWS, or Claude Models on Google Cloud (Anthropic managed). Confirm support for each lever on the actual target.

2. **Remove what cannot ship.** An unsupported lever is dropped ahead of sizing. It stays visible in the report under "skipped", next to the availability reason.

3. **Identify the evidence in hand.** The data determines how a ceiling may be written, because an estimate must never look like a measurement. Usage and cost reports earn a dollar range with the label `measured`. Those reports need a credential and do not cover traffic on every cloud platform; without them, a weaker unit applies.

4. **Fetch Anthropic's Cost Optimization page.** Its measured expectations supply the size of each effect. Take every per-model figure from the freshly fetched copy.

5. **Combine the two inputs.** Apply the published expectation to the matching component of the workload's spend, whether that component was measured or estimated.

6. **Downgrade when the page is unreachable.** A failed fetch means the ceiling is carried as a relative bucket (largest, medium or small) with no per-model number filled in from memory.